`inputRequests` is the field of a `tasks/get` response that lists what an MCP server needs from the client before an asynchronous task can proceed. SEP-2663, the MCP Tasks Extension proposal created 2026-04-27, includes it when the status is `input_required` and takes its definition from Multi Round-Trip Requests (SEP-2322). The field MUST contain all outstanding server-to-client requests, not a selection of them.

```typescript
export interface InputRequiredTask extends Task {
  status: "input_required";
  inputRequests: InputRequests;
}
```

As a Final SEP it is kept as a historical record, so the current Model Context Protocol specification decides current requirements.